**A user typed their email into my MCP elicitation form. Is that enough to know who they are?**

*I'm new to this. My plan was to have the server ask "who are you?", and if the answer is "I am joe@example.com", load Joe's account. Seems simple?*

That plan is the exact case the Model Context Protocol (MCP) specification (2026-07-28) uses to illustrate the wrong approach. In its non-normative examples for elicitation, the feature through which a server asks the user for information via the client, treating input like "I am joe@example.com" as authoritative is marked incorrect. Client-provided identification can be forged, so the typed sentence proves nothing.

The example marked correct is to rely on MCP authorization to identify the user. Decide whose account to load from the identity that authorization establishes, and disregard the typed claim as proof.